A consultant returns from a long leave with a recurring calendar entry, every two weeks, for Model Context Protocol (MCP) security office hours. The entry no longer matches anything that his colleagues attend.

The format changed. On 2026-08-26, the MCP Security Interest Group was restructured as a routing group, and its biweekly office hours were replaced with a monthly agenda-driven call and a digest. The change was recorded with reference to a core maintainer meeting and to discussion #3316 in the modelcontextprotocol/modelcontextprotocol repository: https://github.com/modelcontextprotocol/modelcontextprotocol/discussions/3316. He should delete the old entry and plan for the monthly 45-minute forum call. To have a subject discussed, he adds it to the call for agenda that the facilitators post in the `#security-ig` Discord channel. As a routing group, it hands validated work to the Working Group or SEP that owns it.